Aiko writes a research assistant that pulls documents from a dozen servers run by different teams. Some were updated recently and some have not been touched in months. She wants to skip a document quietly when it is gone, yet her check matches just one error number and misses some of the cases.

These servers speak the Model Context Protocol (MCP), and the proposal SEP-2164 (created 2026-01-28) addresses her mixed fleet. It made `-32602` (Invalid Params) the code for a resource that does not exist, replacing `-32002`. Its migration path says that during the transition, clients SHOULD handle both `-32602` and `-32002` as resource-not-found. Aiko's client therefore tests the JSON-RPC error code against both values:

```python
NOT_FOUND_CODES = {-32602, -32002}

def is_resource_not_found(code: int) -> bool:
    return code in NOT_FOUND_CODES
```

Later protocol changes appear in the current MCP specification, not in the finalized SEP.